JavaScript execution, keyboard navigation and direct manipulation of the document object model (DOM) are the methods a browser agent should rely on when the menu it needs never appears in its screenshots. This can happen because certain dropdowns may open system-level UI outside what the browser viewport captures, a failure unrelated to click accuracy. Anthropic describes the case for Claude Opus 4.7 and the Claude 4.6 family in its computer and browser use guide dated May 13, 2026.